**`agent.tool_use`, `agent.mcp_tool_use` and `agent.custom_tool_use` as confirmation cues**

These three events report an agent's tool calls in Claude Managed Agents (beta), and each has an `evaluated_permission` value. A value of `ask` means that the call needs a `user.tool_confirmation` from you. Reacting to the tool call event directly matters in two cases: the agent has workflow runs open, or the session has async tools. In either case, the session can remain `running` while the call waits for approval. Send your confirmation when the `ask` event arrives instead of holding it until `session.status_idle`.